Switching from the `stable` release channel to `latest` is the remedy when a Claude Code update falls short of v2.1.327 and the user runs a mod that hooks tool calls. That version is the minimum for using such a mod together with Code Mode, an experimental feature where Claude makes its tool calls by writing JavaScript that Claude Code runs. It is higher than v2.1.323, the base version that Code Mode needs.